Two developers at a logistics firm have related problems. Ravi's agent works through a long queue of tasks and eventually hits the context limit. Lena runs a chat product, and her users sit waiting whenever a long conversation has to be shrunk.

Both need compaction, which means compressing conversation history, and the Claude Cookbook at platform.claude.com/cookbook has a recipe for each. Ravi should read "Automatic context compaction" (November 2025), which manages context limits in long-running agentic workflows by automatically compressing the conversation history. Lena's match is "Session memory compaction" (January 2026), which manages long-running Claude conversations with instant compaction, using background threading and prompt caching. The titles are similar, so the descriptions decide: the first centers on automatic compression in agentic workflows, and the second on making compaction instant.